**Someone on my team claims that adaptive thinking is "off the books": only the final answer uses tokens, and the reasoning can't be measured anyway. True?**

Both halves are wrong. Under adaptive thinking, Claude's reasoning takes tokens, and a developer working with the Claude API can count how many. Anthropic's cookbook recipe "Work with thinking blocks" includes that counting, alongside using adaptive thinking and reading and streaming the reasoning. For a related measurement, the Claude Platform example "Comparing effort levels" sends one prompt at every effort level and compares the tokens and time of each run. Either one gives your teammate actual numbers to look at.